**Q: So if I download the results of my Claude Message Batch, every line will have Claude's reply in it, yes? I was going to just grab the text from each one.**

Not every line necessarily holds a reply. In the Claude API, the `result` field on each line of a Message Batch results file reports what happened to that one request, and there are three kinds of outcome. When processing succeeded, `result` contains a Message output. When processing failed, it contains an error response. When processing was never attempted, it states the reason, such as cancellation or expiration. Check `result.type` before reading any output, since only a line whose type is `"succeeded"` has a `message` to pull text from.